**Q: I'm guessing that syncing a user's call logs in Zoom Phone is a GET request, just like reading them. Am I right?**

That's right. According to the Phone API reference in the partner-built Zoom plugin of Anthropic's knowledge-work-plugins repository, both reading and syncing use GET, and a third endpoint handles deletion:

```
GET    /phone/users/{userId}/call_logs
GET    /phone/users/{userId}/call_logs/sync
DELETE /phone/users/{userId}/call_logs/{callLogId}
```

The first gets the user's call logs (`phoneUserCallLogs`), the second syncs them (`syncUserCallLogs`), and the third deletes one of the user's call logs (`deleteCallLog`). These are the Zoom Phone API's per-user call log endpoints, and they belong to the Call Logs tag.